With a release scheduled for next week, a product manager opens the legal memo and wants one answer before reading anything else: can the feature go out, and if not, what is holding it?

The default memo template in the launch-review skill puts that answer first. The skill is part of the product-legal plugin in Anthropic's claude-for-legal GitHub repository, and the template applies when the company has not specified its own house format. Its first section, "Bottom line," is a single paragraph on whether the feature can ship and what has to happen first. A call follows, chosen from four options:

```markdown
## Bottom line

[One paragraph: can this ship? What has to happen first?]

**Call:** [Clear to ship | Ship with conditions | Blocked pending X | Needs escalation]
```

The call is not the approval itself. The skill says it doesn't approve the launch; it informs the approval.